**Our single-page app uses hash routing. Is `https://app.example.com/#/callback` fine as a Claude OAuth redirect?**

*Also, when I mistyped the URL in a test, my error handler never fired.*

The hash route won't work: a Claude Platform OAuth redirect URI can't contain a fragment, which is the part from `#` onward. Choose a plain path instead. Redirect URIs must also use HTTPS. HTTP is permitted only for local-development URIs on `localhost`, `127.0.0.1` or `[::1]`.

Your silent handler is expected behavior. `auth.claude.com` delivers errors to your redirect URI only if the `redirect_uri` you sent matches one registered on the app. Given any other value, it leaves the browser unredirected, so your callback code receives nothing. These rules belong to a beta service and can change.